**`thread` and its short lifetime**

`thread` places a Claude Messages API conversation on a message thread, and message threads are short-lived. An async tool call that runs for minutes can outlive its thread, in which case the request bringing the late result returns a 404 error. If most of your late results would meet that fate, send the conversation without `thread`. Do the same when a call is still running at a `compaction` block.